A freelance illustrator reaches for the same connected app in Claude many times a day and wants it one click away. She set up a shortcut in her browser yesterday, but today it is missing from Claude Desktop.

The shortcut is a pin, which keeps a supported interactive connector (a connector that shows a live app in Claude) in the sidebar. To add one, she hovers over her library in the sidebar, clicks "+" and selects "Pin to sidebar." Pins are saved per browser, so a pin added on the web doesn't appear in Claude Desktop, which explains the missing shortcut.

Some Free accounts don't have the "+," and health and banking apps can't be pinned yet. Pinning is rolling out on the web and in Claude Desktop to accounts with the new Claude experience, and it isn't available on Claude Mobile yet.